**Handoff note: the Claude Fable 5.2 route in our model gateway**

Marek, you take over the gateway on Monday. It forwards internal requests to several Claude models on the Claude API. Here is what I learned about the `claude-fable-5-2` route.

**Validation.** Two families of settings can produce a 400 error on Claude Fable 5.2. One is forced tool use, which means `tool_choice` with type `any` or type `tool`. The other is certain values of the sampling parameters `temperature`, `top_p` and `top_k`. The gateway rejects forced tool use itself with a readable message, and it drops the three sampling parameters, because Anthropic's guidance for this model is to omit them.

**Refusals.** A classifier refusal, where a classifier declines the request, gets its own branch apart from validation errors. The fallback that Anthropic describes is to retry on another Claude model. The Refusals and fallback documentation covers the handling, so check our branch against it.

**Limits.** The old spreadsheet of model limits is gone. The gateway asks the Models API, which exposes limits and capabilities programmatically, for what Claude Fable 5.2 supports.

**Retention.** Teams sometimes ask what terms apply to this route. Claude Fable 5.2 has a model-specific requirement of 30-day data retention. It's unavailable under legacy zero data retention (Legacy ZDR) unless Anthropic gives express authorization, and nothing in the gateway's configuration changes that.